**Does the dangerous-calls variable replace curating `allowed_hosts`?**

*I set `SELF_HOSTED_AGENT_PROXY_BLOCK_DANGEROUS_CLOUD_CALLS` on our self-hosted Agent Proxy. Can I stop worrying about the host list now?*

You still have to curate it. That environment variable adds only best-effort blocks on risky cloud calls. Whether or not it's set, a secrets-file entry with `identity: aws_credentials` or `identity: gcp_access_token`, whose calls run as the proxy's cloud identity, must leave five kinds of host out of `allowed_hosts`:

- Secret and key stores, such as AWS Secrets Manager or Cloud KMS
- Identity services, such as STS and IAM
- AWS CloudFormation
- Services that run commands as the caller, such as `cloudcli.googleapis.com`
- Shared hosts, such as `www.googleapis.com`

Through such hosts, sessions could reach the proxy's cloud secrets or get credentials usable outside the proxy.